**How does the anthropics/skills pptx skill catch typos and forgotten filler like "lorem ipsum"?**

That is the job of content QA, a required step in Anthropic's pptx skill. Claude extracts the deck's text and checks it for missing content, typos and wrong order:

```bash
python scripts/slide_text.py output.pptx
```

For a deck built from a template, the same output is piped to a case-insensitive search for leftover placeholder text:

```bash
python scripts/slide_text.py output.pptx | grep -iE "\bx{3,}\b|lorem|ipsum|\bTODO|\[insert|this.*(page|slide).*layout"
```

If grep returns any results, the skill says to fix them before declaring success.